A staff accountant closing the month notices that something felt off while matching transactions, and she wants to tell the plugin's team without filling in a long questionnaire. She has already explained half of the problem in the chat.

The `tres-request-skill-update` skill, the feedback skill of the TRES Finance plugin for Claude Code, covers this in Step 3, "Dig Deeper". It tells Claude to ask follow-up questions targeted to the category of her feedback, such as bug report or feature request. Claude is to ask one or two at a time and keep the tone "conversational, not interrogative." Questions she has already answered are skipped.

The stated goal is enough detail that someone reading the feedback can understand the context and take action without needing to ask follow-up questions.